**Logging in again without re-approving organization settings**

Signing back in to Claude Code, or switching between organizations, used to bring back a request to approve settings even when nothing in them had changed. As of version 2.1.224 on August 7, 2026, those two actions no longer trigger the request, provided the organization's settings are the same as before. The request in question is the approval prompt for managed settings.